**How to get a whole-application user profile approved for EFS**

These steps apply to Enterprise Frontier Safeguards (EFS) on Claude Platform, on the whole-application path, where one approved user profile covers all of your application.

1. **Set up your organization.** Do this first if it isn't done, and carry out the workspace step of that setup in the Claude Console.

2. **Check for an existing approval.** The goal is one user profile approved for your whole application. When a profile already has that approval, stay with it, even if setup produces another profile.

3. **Notice whether the Console asks about your end users.** The question might appear when you create the workspace with EFS on, or when you turn EFS on for the workspace. If your application has no approved profile yet, this determines what you do next.

4. **If the question appeared,** answering **No** with EFS selected creates or selects the profile, and that profile is marked as non-promptable. Open the **User profiles** page in the Console, copy the profile's ID, and wait for Anthropic to approve it.

5. **If the question didn't appear,** create a user profile of the `application` kind yourself and request EFS approval for it. The same step applies when you turned on EFS with the Admin API.

6. **Request or chase the approval.** Your Anthropic account team handles both the request and any follow-up. Without an account team, reach the Anthropic sales team at https://claude.com/contact-sales.